The wording of the error shows why Claude Code turned down a slash command. If an environment variable is the obstacle, the text is `/<name> isn't available while <VARIABLE> is set`. A provider that lacks the command yields `/<name> isn't available with <provider>`, and an account problem yields `/<name> needs a Claude subscription`. A name that matches no command at all produces `Unknown command: /<name>`, sometimes with a `Did you mean` suggestion and sometimes without one.